Senior staff at an investment firm can put more time into coaching and judgment calls than into reviewing what juniors produce, while juniors begin from established methods rather than from zero. Both effects follow from the firm's best practices being encoded in instruction sets that Claude follows. Anthropic's guide "The AI investment firm" makes this claim and calls those instruction sets skills.